The ZDR copy that Anthropic's Verification Portal may announce while creating an internal organization for Enterprise Frontier Safeguards (EFS, in beta) comes with a waiting period. The internal organization is the separate one for a company's staff use of Claude. Until Legacy zero data retention (Legacy ZDR) is actually on in it, every request sent from it is retained, so traffic from there should be held back. The wait concerns only that new organization; the company's other organizations are unaffected.